Lena builds a quoting bot for a credit union and needs amounts in dollars and cents. While studying the Claude Cookbook "Tool evaluation" recipe (September 2025, Python), she notices that the example calculator returns long decimals and looks for a way to trim them inside the expression.

The example `calculator` tool offers none of the usual functions for it. It does not support `round()`, `int()`, `math.floor()` or other math module functions. In the sample report's mortgage task, the agent (the recipe's code sets the model to `claude-sonnet-4-6`) computed 1,013.3706196517716, tried those three methods, found them unavailable, and rounded manually to 1,013.37. The answer `1013.37` was marked correct.

With this example tool, then, rounding happens outside the tool call. Lena can spot the same workaround in evaluations of her own tool by reading each task's Summary and Feedback.